**Q: My understanding is that with Apollo GraphOS Tools an agent can pull an entire docs page, not just an excerpt. Is that right?**

That's right. The tool for this is Docs Read, exposed as ApolloDocsRead in the Apollo GraphOS Tools MCP server (listed in the Claude marketplace as GraphOS MCP Tools). It retrieves the full content of any Apollo documentation page, in Markdown format. The stated purpose is to let AI coding agents give complete, detailed guidance. Docs Read is separate from the server's Docs Search tool, ApolloDocsSearch, which queries across the documentation to find relevant guides, examples and best practices.